A solo founder, Aiko, has one free hour and wants an AI helper working on her startup's GitHub issues by the end of it. She is looking for the shortest setup.

The easiest way to set up Claude Code Action is through Claude Code in the terminal. She opens `claude` and runs one command:

```
/install-github-app
```

The command guides her through setting up the GitHub app and the required secrets. Two conditions apply. She must be a repository admin to install the GitHub app and add secrets, and this quickstart method is only available to direct Anthropic API users. Aiko is an admin of her repository and uses the Anthropic API directly, so she meets both.